Rafael upgrades an internal Java portal where colleagues upload Claude plugins through beta calls, and the build fails on imports of error classes that it can no longer find.

Anthropic Java SDK 3.22.0 (2026-12-14) took plugins and plugin marketplaces outside beta and reorganized types for beta callers. The error and details types for `plugin_name_taken`, `registration_pending`, `scan_failed`, `scan_pending`, `skill_name_taken` and `unsupported_charset` lost their Beta prefix and moved out of the beta namespace. Rafael drops the prefix from those type names and imports them from outside the beta namespace.

Two more changes touch his portal. Plugin types that had been nested under each use became shared named types, so references to the nested versions need updating. The target of an installation setting lost its `organization_member` variant, so any branch that handles that variant has to go.